# Briefing: what the pptx skill depends on

**Subject.** The pptx skill, found at `skills/pptx/SKILL.md` in Anthropic's GitHub repository anthropics/skills, gives Claude instructions and scripts for creating, editing and reading PowerPoint decks. Its dependencies fall into three groups.

**One npm package.** New decks are made by writing a `pptxgenjs` script. The skill describes `pptxgenjs` as preinstalled and directs Claude to install it only if `require('pptxgenjs')` fails.

**Four pip packages.** The Python dependencies are `python-pptx`, `Pillow`, `defusedxml` and `lxml`. They support four of the skill's scripts: slide_text, which outputs slide content as markdown; thumbnail, which builds a labeled grid of slides; clean, which deletes slides, media and rels that are no longer referenced; and validate, which runs schema, relationship, content-type, chart and slide checks.

**Two conversion tools.** LibreOffice, whose command is `soffice`, is auto-configured for sandboxed environments by way of `scripts/office/soffice.py`. The other tool is `pdftoppm`, which comes from Poppler.

**How the conversion tools work together.** When Claude needs images of the slides for visual inspection, LibreOffice first converts the deck to PDF, and `pdftoppm` then converts that PDF into JPEG files named with the prefix `slide`. These are the two conversion commands in the skill's image workflow:

```bash
python scripts/office/soffice.py --headless --convert-to pdf output.pptx
pdftoppm -jpeg -r 150 output.pdf slide
```

The path to `soffice.py` is relative to the skill's directory.